Several hosts already share the connection that lets a ferry company's dispatchers ask Claude about crew rosters. The developer plans to run duplicate containers briefly on one of them so that an update interrupts nobody, and wonders whether there is room for one more.

That question decides the method. The no-gap Docker Compose change for an MCP tunnel in Claude Enterprise starts a second Compose project, with its own `tunnel-client` container, before the first project stops. One of its four conditions is that the tunnel is below its tunnel client limit. A tunnel that isn't below the limit takes the change with a gap.

The procedure checks capacity again once the new client is up. With the new project's name in `NEW`, read its log:

```bash
docker compose -p "$NEW" logs tunnel-client
```

Continue only when it shows `relay authenticated` and contains no `at capacity` line. Otherwise, remove the new project with `docker compose -p "${NEW:?}" down`.